**I'm building a cost forecast for our Claude API project, and my spreadsheet has one row for "price per request" and one for "cached price". Where do I get those two numbers?**

The spreadsheet needs a different shape, because Claude models are priced per token. Current per-token pricing for every Claude model is on the Pricing page at platform.claude.com/docs/en/about-claude/pricing.

Give each model its own rows. With prompt caching, which lets repeated context be read from a cache, the price of a cache read differs by model, so one "cached price" cannot cover them all. If the forecast is meant to help you choose between models, also record cost per completed task, which is the basis Anthropic recommends for that comparison.